**I'm new to supporting this add-in. Where on a Windows machine does Claude's Office add-in keep its data, and can I just browse to it?**

You can open it in File Explorer. Paste this path:

```
%LOCALAPPDATA%\Microsoft\Office\16.0\Wef\webview2
```

From there, go into `<account>\2\[n]\EBWebView\Default\IndexedDB\`, where `<account>` is the folder for the signed-in Office account. The folders inside are named after the origin, meaning the `scheme://host:port` that the Claude Office add-in is loaded from. For an add-in served from `https://pivot.claude.ai`, the folder is `https_pivot.claude.ai_0.indexeddb.leveldb`. IndexedDB is the browser storage that Office's embedded WebView2 browser assigns to each origin.